When a product and its connector return the browser to different addresses after sign-in, the second redirect URI is registered on the **Settings** tab of the OAuth app. A homepage and a logo belong on the **Appearance** tab. The public identifier of the app, its client ID, can be copied from the app's own page. These tasks all follow the creation of an app for signing in with Claude (beta) in the Claude Console.